Claude Code sessions in third-party deployments of Claude Desktop started receiving model settings from an additional origin on 2026-07-14. With v1.21459.0, the desktop app passed along to those sessions the model configuration that the organization's bootstrap server had delivered, known as bootstrap-delivered model configuration.